**An MCP tool rejects its input: what the task contains**

A tool reports "Failed to process request: invalid input", yet the call went through without any protocol-level problem. If the MCP server ran that call as a task, a handle the client polls for the outcome, the task carries these fields:

```json
"status": "completed",
"result": {
  "content": [
    {
      "type": "text",
      "text": "Failed to process request: invalid input"
    }
  ],
  "isError": true
}
```

Here `isError: true` marks the tool-level error while the status reads `completed`. The case is an example from SEP-2663, the Tasks Extension proposal created 2026-04-27, a Final record that does not track later changes to the MCP specification.